A new parks department wants staff using Claude by Monday. Devon, the tenant administrator, plans to send out the invitation email first and deal with the DNS paperwork later in the month, figuring that it is only a formality.

That order won't work. Claude for Government decides which tenant a user belongs to by looking at the domain of their email address, the part after the @ sign. Until the tenant has at least one verified domain, members cannot sign in. Devon should open the Identity and access page, check whether a verified domain is already listed, and get one verified before announcing the launch. He should begin with the domain of his own email address, because verifying a different one first can cost him access.